Anthropic's xlsx skill (anthropics/skills repository) explains how `not_computed` formulas, the ones LibreOffice cannot evaluate during `recalc.py`, affect other cells. A sound formula that depends on one, directly or indirectly, also reports `#NAME?`; Claude should leave it and tell the user. A cell that tests one, such as `IFERROR(B1,0)`, receives LibreOffice's fallback value. A value that was kept may be stale. The skill tells Claude to say so to the user.